**Q: A colleague said Claude can "look things up in ChEMBL" now. What does that mean in practice?**

Your colleague means the ChEMBL connector. It gives Claude access to EMBL-EBI's ChEMBL database, a manually curated repository of bioactive molecules with drug-like properties, the biological targets they act on, and quantitative measurements of that activity. The purpose is drug discovery work. With the connector set up, you can ask Claude about a compound, a target or an activity value, and Claude retrieves the data from ChEMBL. The integration has one dependency: it relies on Claude's ability to use remote connectors.